Release notes from a language-school app's build agent all sound alike: "should mostly be working." The product manager cannot tell a broken test from a step that never ran or from a feature that is finished.

For long autonomous runs on Claude Fable 5, one sentence in the prompt separates those three outcomes:

```text
Report outcomes faithfully: if tests fail, say so with the output; if a step was skipped, say that; when something is done and verified, state it plainly without hedging.
```

A failing quiz-scoring test is then to be reported together with its output. A skipped translation import is to be called skipped. A verified login fix is to be stated flatly, with no softening words. The sentence belongs with an instruction to audit each progress claim against a tool result from the session before reporting it.